Priya runs IT for a logistics company whose Claude organization is on the Enterprise plan. Her developers use Claude Code on the web, and she wants the company's two GitHub organizations to be linkable to the Claude organization while everything else stays out. She asks whether she can decide that centrally.

She can if she holds the Owner role. On December 1, 2026, Anthropic announced that in Claude Code on the web, Owners on Team and Enterprise plans can choose which GitHub organizations and personal accounts can be linked to their Claude organization. The result is that only the accounts an Owner allows get linked. The choice covers both kinds of GitHub account, so Priya can allow the two organizations and also decide which personal accounts are permitted. She turns the control on under Organization settings > Git providers.